**Finding the right feature helper in the Zoom Video SDK for Linux**

Each feature of the Linux Zoom Video SDK is reached through its own getter. Audio, video, users and screen sharing come from `getAudioHelper()`, `getVideoHelper()`, `getUserHelper()` and `getShareHelper()`. Cloud recording uses `getRecordingHelper()`, RTMP live streaming `getLiveStreamHelper()`, and incoming live streams `getIncomingLiveStreamHelper()`. Chat and the command channel use `getChatHelper()` and `getCmdChannel()`. Phone dial-out, live transcription, CRC, whiteboard and subsessions map to `getPhoneHelper()`, `getLiveTranscriptionHelper()`, `getCRCHelper()`, `getWhiteboardHelper()` and `getSubSessionHelper()`. All are called on `IZoomVideoSDK`.

```cpp
void helpers(IZoomVideoSDK* sdk) {
    IZoomVideoSDKChatHelper* chat = sdk->getChatHelper();
    IZoomVideoSDKCmdChannel* cmd = sdk->getCmdChannel();
}
```